**Why did my Java call lose its `.beta()` after migration?**

*The diff from `/claude-api migrate` dropped `interleaved-thinking-2025-05-14` and changed the client method. Bug?*

That's intended. The `claude-api` skill's `migrate` subcommand removes beta headers that the target Claude model doesn't require. Yours is one example; `effort-2025-11-24` and `fine-grained-tool-streaming-2025-05-14` are others. It also switches calls back from `client.beta.messages.create()` to `client.messages.create()`, which these SDK languages spell differently:

| Language | Before | After |
| --- | --- | --- |
| Java | `client.beta().messages().create()` | `client.messages().create()` |
| Go | `client.Beta.Messages.New()` | `client.Messages.New()` |
| C# | `client.Beta.Messages.Create()` | `client.Messages.Create()` |
| PHP | `$client->beta->messages->create()` | `$client->messages->create()` |